A bicycle repair shop's diagnostic helper is written in Go, and its request builder fills in a reasoning setting from an old config file. The developer, now switching to Claude Opus 5.6 (`claude-opus-5-6`), wonders which value switches reasoning on.

None is needed, because adaptive thinking is always on for Claude Opus 5.6. A Messages API request has two valid forms: leave out the `thinking` field (named `Thinking` in the Go and C# SDKs), or give it the type `"adaptive"`. Both produce adaptive thinking, and any other thinking setting can return a 400 error. The simplest fix is to stop filling in `Thinking`. The explicit form, shown here in Python, is also accepted:

```python
client.messages.create(
    model="claude-opus-5-6",
    max_tokens=16000,
    thinking={"type": "adaptive"},
    messages=[{"role": "user", "content": "Why does my chain skip under load?"}],
)
```